**Writing a handler that survives unfamiliar entries**

Skip what you don't recognize: that is the rule for code that parses the Claude API's reports about thinking blocks. Three known cases involve a dropped block, typed `thinking_dropped`, and differ by cause: a changed prefix (`prefix_binding_mismatch`), a model that can't read the producing model's blocks (`model_binding_mismatch`), or a different account (`organization_binding_mismatch`). The fourth involves an invalid block that was let through, typed `thinking_mismatch_allowed`, with the reason `prefix_binding_mismatch`. All four arrive in `input_transformations`, which models that support thinking return when you send the beta header `thinking-binding-controls-2026-08-01`.